**No redirect URIs to register for in-app Google sign-in**

Administrators setting up Google sign-in inside Claude Desktop on 3P, for use with Google Cloud's Agent Platform (formerly Vertex AI), never have to add a redirect URI. Loopback redirects to `http://127.0.0.1:<port>` are allowed automatically for the client type that this flow uses. What they do need to keep is the Client secret and the Client ID, recognizable by its `.apps.googleusercontent.com` ending. Both are generated at **APIs & Services → Credentials → Create credentials → OAuth client ID** when the application type chosen is **Desktop app**.